An accountant complains that Claude will not build her a spreadsheet file in a chat, while a colleague says that his Cowork tasks reach the internet without trouble. Their workspace administrator suspects a bug.

Two Boolean values from the Compliance API endpoint `GET /v1/compliance/organizations/{organization_id}/settings` can explain the difference. `code_execution_enabled`, shown to admins as "Cloud code execution and file creation", reports whether Claude can run code in the cloud and create files in chats. It covers chats only, because Cowork and Claude Code have their own settings.

`code_execution_network_egress_enabled`, the admin setting "Network access", reports whether code that Claude runs in chats has network access. Its value is false whenever code execution is off for chats, even if Cowork has network access. Two false values are therefore consistent with both reports: chats cannot run code, and Cowork may still be online.